"Sonnet or Opus?" has stalled the planning meeting at a company that makes a study-flashcard generator. The product runs on an older Claude version, and the team is split between Claude Sonnet 5.6 and Claude Opus 5.6. One engineer has been collecting impressions from friends to break the tie.

For a team migrating between Claude models, the place to find performance comparisons is the Models overview in the Claude Platform documentation. It suits this question better than the other references that go with a migration: the API overview is for detailed specifications, and the Claude Platform release notes are for API updates.

The team reviews the Models overview for performance comparisons and chooses a destination. Then it follows the matching guide, either the Claude Sonnet 5.6 migration guide or the Claude Opus 5.6 migration guide, to carry out the upgrade.